**Two Claude Code installs and no permission to remove the npm one**

On macOS or Linux, a permission error can stop this command from removing a global npm copy of Claude Code:

```bash
npm uninstall -g @anthropic-ai/claude-code
```

You can leave that copy in place and make the shell find the native `claude` ahead of it. Having `~/.local/bin` somewhere in PATH isn't enough: it has to come first, which you set with `export PATH` in Zsh or Bash. Should `~/.local/bin/claude` not exist yet, create it beforehand with `claude install`. The fix worked if `which -a claude`, run in a fresh terminal, shows `/home/you/.local/bin/claude` or `/Users/you/.local/bin/claude` at the top.